# Pairing session: where the Files API fits around code execution

Two developers are building a report generator with the Python SDK, `claude-opus-5-6` and the code execution tool on the Claude API.

**Junior:** Our input is an XML export. Can the sandbox read it?

**Senior:** Yes. XML is among the types its Python environment processes, along with CSV, JSON, Excel in .xlsx or .xls form, images in JPEG, PNG, GIF or WebP, and text files like .txt, .md and .py.

**Junior:** How does it get in?

**Senior:** Upload it with the Files API, name it in a `container_upload` block, and include the tool.

```python
from pathlib import Path
import anthropic

client = anthropic.Anthropic()
file_object = client.files.upload(file=Path("orders.xml"))

response = client.messages.create(
    model="claude-opus-5-6",
    max_tokens=4096,
    messages=[{
        "role": "user",
        "content": [
            {"type": "text", "text": "Compute weekly totals and save them as totals.csv"},
            {"type": "container_upload", "file_id": file_object.id},
        ],
    }],
    tools=[{"type": "code_execution_20250825", "name": "code_execution"}],
)
```

**Junior:** Will Claude run code for that?

**Senior:** It fits two triggers. File parsing and data analysis are reasons to execute, and "compute" is an explicit request, like "run" or "execute." Visualization, simulations, algorithms and non-trivial math are the others.

**Junior:** And the output?

**Senior:** The Files API again. A file saved to the output directory has its ID in the tool result. Given that ID, fetch the metadata for the filename, then the content:

```python
def save(file_id: str) -> None:
    file_metadata = client.files.retrieve_metadata(file_id)
    file_content = client.files.download(file_id)
    file_content.write_to_file(file_metadata.filename)
```